The LlamaParse plugin for Claude, listed in the Claude marketplace, includes seven document-processing tools:

- `parseFile`
- `parseWithLiteParse`
- `extractFile`
- `generateExtractionConfig`
- `classifyFile`
- `splitFile`
- `estimateFileComplexity`

LiteParse, named in the second tool, is the open-source parser from the makers of LlamaParse. The plugin connects Claude to the LlamaParse service, and using it requires a LlamaParse account.